Realistic distribution, in the task design checks of Claude Platform's eval health checklist, concerns whether an eval's cases resemble real use. The method is to take a handful of cases and compare them with production traffic. Any obvious divergence gets named up front, so that people reading the scores can calibrate how far the results transfer to the deployed application.